Reading a session log from her spreadsheet-cleanup product, a developer notices that one tool call failed although no user was asked about it, and the agent carried on. She suspects her approval screen dropped a request.

Nothing was dropped. Under the Claude Managed Agents `auto` permission policy (`permission_policy: { type: 'auto' }`), the server can deny a call itself. The tool-use event then has `evaluated_permission === 'deny'`, and `evaluation.evaluated_permission.reason_code` is `'high_risk'` or `'indeterminate'`. The agent receives an error tool result, and the session keeps running without waiting for the client.

She can surface these denials as read-only notes. In this TypeScript loop, `showNote()` is her own function:

```ts
for await (const event of stream) {
  if (
    (event.type === 'agent.tool_use' || event.type === 'agent.mcp_tool_use' || event.type === 'agent.custom_tool_use') &&
    event.evaluated_permission === 'deny'
  ) showNote(event.id, event.evaluation)
}
```

No `user.tool_confirmation` should follow, because confirming a server-denied call returns a 400.